Before a training session, Ingrid needs to email everyone in her organization who uses Claude for Government. She is an organization owner, and she has been copying addresses into Outlook one row at a time.

Release 2026.09.22.1 of Claude for Government added a **Copy user email addresses** button to the Users page. It opens a page where organization owners and tenant admins can copy the email addresses of everyone in an organization who has not been deactivated. The addresses come separated by commas or, for Outlook, by semicolons, so Ingrid copies the semicolon version and pastes it into her message.

A large organization takes more than one copy. Release 2026.09.30.1 changed the page to show a list of more than 450 addresses in parts of up to 450, each with its own Copy button.